**Turning on fast mode for a chat feature**

*Hello! Someone on my team mentioned Claude has a "fast mode" and I'd like to try it in our C# chat app. Is it a different model name, or something nested like effort is?*

It is a property of the request. In the Claude C# SDK, set `Speed = Speed.Fast` directly on `MessageCreateParams`, at the same level as `Model` and `MaxTokens`, and send it with the non-beta `client.Messages.Create`. This example uses the ordinary model ID `claude-opus-5-5`:

```csharp
var response = await client.Messages.Create(new MessageCreateParams {
    Model = "claude-opus-5-5", MaxTokens = 4096,
    Speed = Speed.Fast,
    Messages = [new UserMessageParam { Content = "Suggest a team name" }],
});
```

For this call, `Speed` and `MessageCreateParams` come from `Anthropic.Models.Messages`.